Strib Walker, Head of Product at the finance AI company Rogo, told Anthropic that finance demands very bespoke tools and that the difference between "looks right" and "is right" is enormous. What counts as right, he said, varies by specialty, firm, industry, team, and even individual senior preferences. In his view, general models may understand standard financial line items from a 10-K, yet they often miss nuances such as which ratios matter most, which peers are appropriate, or how information should be presented.